**Q: I assumed Claude Code's auto mode was for interactive sessions only. Does it work with `claude -p`, and will it pause if it keeps getting blocked?**

Auto mode, which lets commands run without you approving each one, works with `-p` when you pass the flag:

```bash
claude -p "prompt" --permission-mode auto
```

Don't count on a pause, though. In a non-interactive run, a block from auto mode's classifier denies that one action and Claude carries on. Repeated blocks don't pause the run the way they do in a terminal session. Read up on how the block thresholds apply to non-interactive runs before you rely on auto mode in a script.